**Why a Slack user without a Claude account can use saved access**

Someone in a Slack channel can ask Claude to work with your organization's saved connectors or domains without holding a Claude account. That is the default when a Claude Tag bundle, a named set of such access, applies to that channel, to a workspace, or to Slack: Claude Tag sessions there get the bundle. To narrow the audience, restrict who can use Claude in Slack. The bundle's scope itself comes from the **Where it applies** switches in **Organization settings > Claude Tag** on claude.ai.